"It keeps closing on me," says Rafael, a system administrator in his first week with Claude Code. He often starts typing a request, changes his mind and throws it away with Ctrl + C. Sometimes the text is discarded as he expects. Other times, when he had typed nothing yet, the program quits.

Both results are the intended behavior. In Claude Code, Ctrl + C does one of two things depending on the state of the prompt. With input in progress, it cancels that input. On an empty prompt, it exits Claude Code. Rafael should check that there is something to cancel before pressing it. To stop Claude in the middle of a response, the key is Esc. After an accidental exit, `/resume` reopens a previous session. Shortcuts can differ slightly by terminal and IDE; `?` lists the exact set.